Before a board meeting, a nonprofit grant writer named Lena needs to pull figures from a budget spreadsheet, a PDF report, and a Word file stored in her Drive. Claude's Google Drive connector reads them all: it handles Sheets, Slides, PDFs, images, and MS Office files, and it searches for and retrieves Google Docs. Claude can look up a file's metadata and preview it directly, with no search needed beforehand. Lena can also ask who has access to the report, since the connector views file permissions, or ask what changed lately, since it lists recent changes to her Drive. She should remember that Claude extracts text content only when reading a Drive file. A picture embedded in one of her documents is not processed.